An MCP server author who wants one particular tool argument to be visible in the HTTP headers, and not only inside the JSON-RPC body, marks that parameter in the tool definition. Under SEP-2243, the Final Model Context Protocol proposal for the Streamable HTTP transport created 2026-02-04, the marker is the extension property `x-mcp-header`, written in that parameter's schema within the tool's `inputSchema`, for example `"x-mcp-header": "TenantId"`. Servers are permitted to do this but are not obliged to. Later protocol changes are covered by the current specification rather than the SEP.